`claude-sonnet-5-5` identifies Claude Sonnet 5.5, which Anthropic released on September 28, 2026. The launch covered five platforms:

- the Claude API
- Claude in Amazon Bedrock
- Claude Platform on AWS
- Claude Models on Google Cloud (Google managed)
- Claude in Microsoft Foundry

The model was available on each of them when it was announced.